**Q: At the end of the incremental setup example in plugin-dev, I believe the user can edit one setting without redoing everything. Is that so?**

Yes. In Phase 4, Final Review, of the Build Configuration Incrementally pattern, found in the interactive-commands reference of the plugin-dev plugin's command-development skill, the example Claude Code slash command presents the complete configuration. It then asks for confirmation with AskUserQuestion, the tool that offers the user a set of choices:

```markdown
Question: "Is this configuration correct?"
Options:
  - Yes (Save and apply)
  - No (Start over)
  - Modify (Edit specific settings)
```

Modify is the option you have in mind, since it edits specific settings. Yes saves and applies the configuration, and No starts the setup over.